**Leaving headroom under a hard spending ceiling**

A team that must never exceed a fixed amount should account for overshoot when its Claude Managed Agents session (beta) uses workflow runs. The size of the possible excess grows with parallelism: a run with 40 working threads may complete up to 40 model requests that were already started, one for each thread, after all open runs are told to pause. The trigger for that pause is the session's budget.